**Report everything first, filter second**

To end up with a short list of serious bugs, collect the full set of findings and narrow it afterward in its own pass. This order is recommended for code review with Claude Opus 5. Putting the restriction directly in the review prompt can backfire: told to "be conservative" or to "only report high-severity issues," Claude Opus 5 may comply to the letter, and the review then contains fewer findings.